**Our old pod spec mounted the Idira SWA Agent directory into the spiffe-helper sidecar. With a token provider for the Claude API, can that mount just go away?**

It moves to the application container, because your code now fetches the JWT-SVID (the identity token exchanged for an Anthropic access token) from the Idira Secure Workload Access Agent directly. In Kubernetes, use a `hostPath` volume to mount `/tmp/swa-agent/public` at that same path in the application container, then tell the SPIFFE client library where the socket is:

```bash
export SPIFFE_ENDPOINT_SOCKET="unix:///tmp/swa-agent/public/api.sock"
```

Treat the socket as sensitive and limit which processes can reach it. A process that can fetch your workload's JWT-SVID can call the Claude API as your workload.